Anthropic's article "Preparing your security program for AI-accelerated offense" recommends adding static analysis and AI-assisted code review to the continuous integration pipeline, and blocking merges on high-confidence findings. It anticipates an objection: if false positives make blocking impractical, Anthropic says teams should keep the check and address the tooling. For a definition of success, the article points to the OWASP Application Security Verification Standard, which defines what "passing" a test looks like at three different levels of rigor.